**Q: The Zoom meeting UI shows up fine in my iOS app, but the user never gets into the meeting. That must be a listener bug, right?**

Listeners are not where the Zoom plugin's runbook points for this symptom. In the fast decision tree of the Meeting SDK iOS 5-Minute Preflight Runbook, in the partner-built Zoom plugin for Claude, a UI that loads but cannot join points to a wrong role, ZAK or password field, or to invalid meeting data. The ZAK is the credential used for host start flows when needed. Listener problems appear in that tree under a different symptom, random event behavior.